Kofi works alone on a side project and has nobody to look over his changes. After an hour of building a payment form with Claude Code, he asks Claude in the same conversation whether the code looks right, knowing that he is asking the author to grade its own work.

In the Claude Code terminal, `/code-review` gives him a second reader. The command reviews the diff in a fresh subagent, a separate worker that Claude delegates to, and that subagent hasn't seen Kofi's conversation. The check therefore comes from someone who didn't write the code.

Kofi types `/code-review` once the change is ready. It is one of several ways to check work in Claude Code, alongside asking for tests in the prompt, setting a `/goal` condition, or configuring a `Stop` hook.